# Handover note: our Claude Enterprise MCP tunnels

Welcome to the on-call rotation. This note explains why our two clusters, east and west, handle MCP tunnel certificates the way they do.

**How we deploy.** The tunnel stack for Claude Enterprise supports Helm, Argo CD, `kubectl apply` and Kustomize, plus Docker Compose for a Linux host. Both of our clusters use `kubectl apply`.

**What we could choose from.** There are three certificate options: a setup token, your own certificate authority (CA), and your own server certificate. They vary in which tasks the stack's setup component performs.

**Why we have no setup token.** We wanted east and west to share one CA. A setup token doesn't permit that, which moved us to our own certificates.

**Why we also issue the server certificate.** Deploying with `kubectl apply` requires your own server certificate for the stack's proxy, and Kustomize carries the same requirement. That ruled out stopping at our own CA.

**What the deployments need.** Our CA was added in claude.ai, a step for someone who is an Owner or Primary Owner. Because of that, each stack needs a connect token and needs neither a setup token nor access to `api.anthropic.com`. If you look for a setup token in either cluster and find none, nothing is missing.

**What you now look after.**

- The server certificate. We issue it, so we check and renew it.
- The CA. It has to be replaced in time, before it expires. That duty isn't a consequence of our choice: it applies under all three options, including the setup token.